To give Claude read and write access to local files in a Cowork project, attach them as **Folders**. Guidance that should apply to each session goes in **Instructions**, and URLs for a dashboard, document or repository go in **Links**. Knowledge already built up in a claude.ai project comes in through **Projects from Chat**. What should carry over between sessions is kept in the project's own **Memory**, and the project's purpose is stated in its **Description**. None of these six is fixed at creation, since all of them remain editable later.